The Claude Academy course on giving Claude the right context has a few prerequisites. Learners should already have made a first request to Claude. For the agent lessons, they are also expected to know tool calls and the agent loop, both of which Claude Platform 101 teaches. All code in the course is Python, and the ability to read Python is sufficient.